Anthropic's article "Don't let infrastructure slow down your agent build" recommends prioritizing value over building a holistic system that covers all use cases. It illustrates the point with an engagement that was recent when the article appeared in December 2026. A customer asked Anthropic for help with agent platform infrastructure, and the two agreed to pick a few real agent use cases first and to use those to decide and validate the platform work.